**Q: I was hoping to hand over a ticker, grab coffee, and come back to a finished valuation. How much back-and-forth does Anthropic's dcf-model skill expect from me?**

Expect five confirmations. The `dcf-model` skill in the financial-services repository tells Claude not to build a Discounted Cash Flow model end-to-end, and to show you each of these before continuing:

1. The raw inputs block (revenue, margins, shares, net debt) after data retrieval.
2. The projected top line and growth rates.
3. The full free cash flow schedule.
4. The WACC (weighted average cost of capital) calculation and its inputs.
5. The equity bridge (EV → equity value → per share, where EV is enterprise value), after terminal value and present value.

The skill's reasoning is that a wrong margin assumption found after the sensitivity tables are built means rebuilding everything downstream.